**The role check behind Foundry calls from the Claude Office add-in**

Access to a Foundry resource can rest on an Azure role and involve no stored key at all. Azure first validates a bearer token and afterwards confirms that the signed-in user has the **Cognitive Services User** role on that resource. The Claude Office add-in supplies the token: an Entra access token audienced to `cognitiveservices.azure.com`, attached to each Foundry request in the `Authorization: Bearer` header and renewed ahead of its expiry. This flow is the add-in's keyless Foundry mode, enabled with `gateway_auth_source=entra` alongside `azure_resource_name`.